**Q: My prompt asks Claude Sonnet 5.5 for one JSON record per line. Keeping only the last value loses records. Should I grab first `{` through last `}` instead?**

No. Claude Sonnet 5.5 occasionally writes a draft ahead of its final JSON, and that span would capture both. For an answer made of several values, keep the last run of values separated only by spaces, commas, or line breaks. In Python, applied to the content of the `text` blocks:

```python
import json

def last_json_run(text):
    decoder = json.JSONDecoder()
    run, end, i = [], 0, 0
    while i < len(text):
        if text[i] in "{[":
            try:
                value, new_end = decoder.raw_decode(text, i)
            except json.JSONDecodeError:
                i += 1
                continue
            if text[end:i].strip(" ,\r\n"):
                run = []
            run.append(value)
            end = i = new_end
        else:
            i += 1
    return run
```

Treat `stop_reason` `"max_tokens"` as failed, check the fields, and retry once if they're missing.